Tomás maintains the backend of a bicycle rental service. Sometimes he wants a quick vulnerability check on his own work whenever he feels uneasy about it. He also wants something that looks at his teammates' proposed changes without anyone having to remember to ask.

Claude Code's automated security reviews cover both needs, because they can be used in two ways. For checks on demand, Tomás opens a Claude Code session and types the command:

```
/security-review
```

For the hands-off case, he sets up the security review through GitHub Actions, which reviews pull requests automatically when they are opened. The command runs when a developer decides to run it, while the GitHub action responds to new pull requests. In either form, the review adds to manual code review and is not a substitute for it.